**Q: My Terraform-managed agent on Amazon Bedrock uses web fetch, and there's one ad host I never want it to pull from. How do I exclude just that one?**

Add it to `blocked_domains`. This List of String attribute is part of the `web_fetch` entry under `tools.agent_toolset_20260401.configs` in the Anthropic Terraform provider's `anthropic_beta_bedrock_agent` resource. The tool never fetches a URL whose host is one of the listed domains or a subdomain of one, so blocking a host also blocks everything beneath it. If your config already sets `allowed_domains`, the allowlist of hosts, you have to choose between the two, since `blocked_domains` cannot be combined with it.

```terraform
tools = [{
  agent_toolset_20260401 = {
    configs = [{ web_fetch = { blocked_domains = ["ads.example.com"] } }]
  }
}]
```